An engineer designing her own AI build tool is unsure whether a single model should do every job or whether the work should be split up. She looks for how an established product arranges it.

Lovable, which builds apps from plain-language descriptions, splits the work. Anthropic's case study on the company says it runs on an agentic architecture, and product lead Alexandre Pesant described it: "We have a harness around a main agent that can use subagents to orchestrate tasks effectively, with the right models at each step."

The roles are distinct. The main agent reasons about a build. Subagents are the agents to which it hands smaller pieces of work. Each task is matched to the model best suited to it, so model choice in Lovable's design is made task by task.